**Claude Code auto mode on Bedrock: local classifier or server-side?**

Claude Code 2.1.273 (September 15, 2026) made the local classifier the default for auto mode on Bedrock, and did the same on Vertex and Foundry. Switching to the platform's server-side classifier took one environment variable, `CLAUDE_CODE_AUTO_MODE_SERVER`, set to `1`:

```bash
CLAUDE_CODE_AUTO_MODE_SERVER=1 claude
```

With the variable left unset, 2.1.273 used the local classifier on those three platforms. Anthropic described that default as holding "for now", so don't treat it as permanent. On a newer release, run `claude --version` and read the Claude Code changelog entries after 2.1.273 before assuming that local is still the default.